**Path-based proxy rules for Claude Code model requests**

A proxy rule that matches nothing but the exact path `/v1/messages` can miss some of Claude Code's model requests, since they can also go to paths beneath `/v1/messages/`. Write the allow or inspection rule as a prefix match on `/v1/messages`. The Claude API host to allowlist for this traffic is `api.anthropic.com`, which Claude Code also contacts to log telemetry events, fetch feature flags, and run WebFetch's domain safety check.